**Which Bedrock API sits underneath the Anthropic SDK, InvokeModel or Converse? I'm asking because I need to know where a beta name belongs.**

InvokeModel. Amazon Bedrock's `bedrock-runtime` endpoint offers both APIs, and the Anthropic SDK and the `ant` CLI both call InvokeModel there.

InvokeModel takes its betas from the request body, in an array called `anthropic_beta`. It doesn't read them from a header. If you assemble the JSON yourself, the field looks like this, shown with the beta for compaction on demand:

```json
"anthropic_beta": ["compact-2026-09-04"]
```

With the Anthropic Python SDK, you don't write that field. Pass `betas=["compact-2026-09-04"]` to `client.beta.messages.create` on an `AnthropicBedrock` client, and the SDK places it in the body.